Some tools can answer with `tool_reference` blocks, and their calls are best handled without the async pattern in the Claude Messages API: let the tool complete, send a single final result, and put no other block next to the references. An added caption, image or document leads to the 400 error `cannot be mixed with other content`. If the references ride in a result with `status: "running"`, or in a later result for an already answered call, the API reports ``a `tool_result` that holds a `tool_reference` block``.